**Aren't Artifacts in Claude just for code? I mostly write reports and make charts, so I've ignored them.**

Code is only one of the things they handle. Artifacts let you create and iterate on documents, code, analyses and visualizations right within a Claude conversation. A written report counts as a document and a chart counts as a visualization, so both of your main tasks fit.

Iteration is built into the idea: you produce a first version in the conversation and keep refining it there. When the work is ready for other people, Artifacts can be exported and shared. For Claude Enterprise users they're among the core features, along with Projects, that introductory training is meant to cover.